The two on/off networking settings of a `limited` Claude Managed Agents (beta) environment, `allow_package_managers` and `allow_mcp_servers`, have no bearing on the web tools. The first opens package manager hosts to code in the sandbox and the second opens no host to that code, but neither adds a host for web search or web fetch. A support agent that fetches help center pages, for example, has that host listed in the environment's `allowed_hosts`.